**Blank thinking blocks from Claude Sonnet 5.6 are expected**

A thinking block with no text in a Claude Sonnet 5.6 response reflects the model's default for `thinking.display`, which is `"omitted"`. Claude Sonnet 5 and 5.5, Haiku 5.5, Opus 4.7, 4.8, 5, 5.5 and 5.6, Fable 5, 5.1 and 5.2, and Mythos Preview, 5, 5.1 and 5.2 share that default in the Claude API. Summary text comes back on request:

```json
{"thinking": {"type": "adaptive", "display": "summarized"}}
```